**"No Webhooks Received": checklist for a Zoom Team Chat bot**

"No Webhooks Received" is an entry in the Team Chat troubleshooting guide of the Zoom plugin for Claude (anthropics/knowledge-work-plugins). Its checklist has five items: ngrok is running (`ngrok http 4000`), the Bot Endpoint URL in Zoom Marketplace matches the ngrok URL, the server is running (`node server.js`), the slash command is configured in Zoom Marketplace, and the bot is installed in the account. The test that follows uses the bot's slash command:

```bash
# In Zoom Team Chat, type:
/yourbot test

# Should see webhook in server logs
```